Picture a document split into nine chunks, with chunk 9 as the one Claude must situate. Sending chunks 1 to 3 along with chunks 7 and 8 is enough. The opening chunks earn their place because the start of a document often holds a summary or abstract, while the chunks just before the target supply local context. This pairing of opening and preceding chunks is the reduced context used for contextual retrieval on large documents, as shown in the Claude Academy course "Claude with Amazon Bedrock".